**Q: Our agent is pinned to claude-opus-4-6. Do we have to move to a 5-series model for Claude Managed Agents workflow runs?**

No, `claude-opus-4-6` is supported. Workflow runs (beta), in which the server executes a program the agent wrote to coordinate other agents, support these models:

- **Opus:** `claude-opus-5-6`, `claude-opus-5-5`, `claude-opus-5`, `claude-opus-4-8`, `claude-opus-4-7`, `claude-opus-4-6`, `claude-opus-4-5-20251101`
- **Sonnet:** `claude-sonnet-5-6`, `claude-sonnet-5-5`, `claude-sonnet-5`, `claude-sonnet-4-6`
- **Haiku:** `claude-haiku-5-5`, `claude-haiku-4-5-20251001`
- **Fable:** `claude-fable-5-2`, `claude-fable-5-1`, `claude-fable-5`
- **Mythos:** `claude-mythos-5-2`, `claude-mythos-5-1`, `claude-mythos-5`, `claude-mythos-preview`

Several 4-series models appear in the list alongside the 5-series ones. Two IDs carry a date suffix, `claude-opus-4-5-20251101` and `claude-haiku-4-5-20251001`, so copy those exactly.